The `daily-production-report` skill in Anthropic's Claude for Manufacturing plugin builds each morning report for one production day. A plant running three shifts has work that crosses midnight, and the skill does not fix one universal rule for it. The production-day attribution rule, which decides the day such work belongs to, is configured per site, and the report states which convention is in use.